`claude-3-haiku-20240307` is the model ID of Claude Haiku 3, which Anthropic retired on April 20, 2026. Retirement meant that all requests to this model began returning an error, so code that still sends the ID gets no model response. Anthropic's recommendation to developers using it was an upgrade to Claude Haiku 4.5.